**Just inherited this Claude integration from someone who left. How can I tell whether we're on Legacy ZDR, and who do I ask about deleting data from features it doesn't cover?**

Start with your contract terms, which can confirm whether your organization has a Legacy zero data retention (ZDR) arrangement for the Claude API. Your Anthropic account representative can confirm it as well. The same representative handles your second question: contact them to discuss deletion options for data from features that aren't ZDR eligible, such as the Batch API, the Files API or the code execution tool.